**Questions and answers: passing ordinary Python objects to the Anthropic SDK**

*Can a plain function become a tool for Claude?* It can. The Anthropic Python SDK supports tool use, also known as function calling, and its helpers let tools be defined and run as pure Python functions. Import the decorator with `from anthropic import Anthropic, beta_tool` and apply `@beta_tool` to the function.

*Where does the tool's schema come from?* The decorator generates it from two things that the function already has, its signature and its docstring.

*Who calls the function when the model asks for it?* The tool runner does. With `get_weather` defined as a `@beta_tool` function, the call, which sits in the client's `beta` namespace, looks like this:

```python
runner = client.beta.messages.tool_runner(
    max_tokens=1024,
    model="claude-opus-5-6",
    tools=[get_weather],
    messages=[{"role": "user", "content": "What is the weather in SF?"}],
)
for message in runner:
    print(message)
```

An API request goes out on every iteration. A response that calls one of the supplied tools causes the runner to run it, and the next iteration returns the result to the model.

*Which objects are accepted for a file upload?* There are three forms: a `PathLike` object such as `pathlib.Path`, a `(filename, content, content_type)` tuple, and a `BinaryIO` file-like object.

```python
client.files.upload(file=Path("/path/to/file"))
client.files.upload(file=("file.txt", b"my bytes", "text/plain"))
```

*Do uploads change under `AsyncAnthropic`?* The async client has exactly the same upload interface. Given a `PathLike` instance, it also reads the file's contents asynchronously, with no extra code.